**I'm new to this. We've only ever called Claude through Amazon Bedrock, and I don't think we have any login with Anthropic. How do we get set up to offer end customers zero data retention?**

A company that reaches Claude solely through Amazon Bedrock may well have no Anthropic organization yet. If that's your situation, your admin should create a free account in the Verification Portal at https://portal.anthropic.com and select **Company or organization**.

The order matters: this has to happen before you request zero data retention (ZDR) access in AWS. The organization has a second job later on, since it is where you create the user profiles for your end customers.